**Q: Where did my old Skilljar certificates go? Can't see them in Claude Academy.**

They show up only after you import your anthropic.skilljar.com history into Claude Academy. Once that's done, every certificate is listed on Academy's Your learning page in the form of a completion badge, which keeps the date you originally earned it. You can download or share it from there.

If you want the original certificate PDFs as well, save them from anthropic.skilljar.com soon. The old site closes in early December, and after that no certificate can be downloaded from it.